# Admin briefing: requests to expect when members move Claude Science work into Claude

On Team and Enterprise plans, several Claude Science (beta) settings that members had in the standalone app now depend on an admin or Owner.

**Allowed websites.** These don't come over automatically on Team and Enterprise. Members copy their list, or find it in the full report that they can download after adding their work, and ask the admin to add the sites. The list matters because code running in the cloud reaches only the sites that plugins and settings allow. Where no admin is involved, a person adds a site in Settings > Capabilities. After a site is added, wait a few minutes and start a new chat.

**Custom connectors.** An Owner usually adds them, and members then connect with their own accounts. The **Add** button for some custom connectors on the last screen of the move, the screen that lists skipped skills, Specialists and large files, is for Pro, Max and Ultra. Connector sign-ins and cloud storage connections must also be set up again, where Claude supports them.

**API keys.** Members can save a key again for a site that a plugin lists, once the admin turns that on. Claude doesn't use the key while the same site is in the allowed websites. Passwords and keys for sites that no plugin lists aren't available in Claude yet, though some services offer sign-in instead.

**Auto-review.** This automatic check of Claude's work runs when an analysis finishes and draws down usage faster. The admin must allow it, and it stays off until a member turns it on, even if it was on in the app. A moved chat where it doesn't run calls for a new chat. While it is off, members can run the Reviewer on demand.